**Decision guide: default or fine-grained tool streaming in the Claude API**

Streaming a Claude API request that uses tools gives the application live updates as tool arguments are generated, which makes for a more responsive experience. There are two ways those arguments can be delivered.

| | Default | Fine-grained tool calling |
|---|---|---|
| JSON validation by the API | On | Off |
| Delivery | Pauses, then bursts, because chunks are held until a complete, valid top-level key-value pair is ready | As fast as Claude generates the chunks |
| Invalid JSON such as `"word_count": undefined` | Caught by the API, which may wrap the problematic value in a string | Must be handled by the application |
| Setup | None | `eager_input_streaming` set to `True` on the tool |

**Stay with the default** unless there is a specific reason to change. It serves most applications well. One caveat applies: when validation catches a bad value and wraps it in a string, the result might not match the schema the application expects.

**Consider fine-grained tool calling** when:

- users need to see real-time progress while tool arguments are being written,
- the application should begin processing partial tool results as quickly as possible, or
- the buffering delays are hurting the user experience.

A further condition concerns the developer, who should be comfortable implementing robust JSON error handling, since the API no longer screens the arguments. A team whose users complain about stalls in a live preview of a tool call, and which is ready to write that error handling, fits the feature. A team that only uses the finished arguments can keep the default.